**Two decisions that belong in the session creation request**

Whether an agent may keep working during its tool calls, and how much that may cost, are both settled at one moment in Claude Managed Agents (beta): when the session is created. Neither the behavior nor a session budget can be introduced afterward. Extra runtime and token costs are possible, so a developer who wants a limit includes the budget up front, with its amount in cents ("500" is $5). The behavior itself comes from the `async_tools` field, shown here in Python without a budget:

```python
session = client.beta.sessions.create(
    agent=agent.id,
    environment_id=environment.id,
    async_tools={"type": "enabled"},
)
```